TRES Finance's Ledger Reconciliation report holds 57 columns in its raw_data, according to the catalog in the tres-report-advisor skill of the TRES Finance plugin for Claude Code. Key columns include Balance ID, Wallet Name/Address, Asset Name/Symbol, Platform, Open/Close Running Balance (T/$), Open/Close Historical Balance (T/$), Open/Close Reversed Balance (T/$), Inflow/Outflow/Fees (T/$), Realized Gains ($), Unrealized Gains ($), Slippage (T/$), Check columns, Has Price? and Unit Prices. The marker (T/$) means a value appears as both a quantity and a dollar amount.